**Suppose Claude is halfway through a feature under the cwc-long-running-agents conventions and I toss it another task. My understanding is that it's supposed to write the task down and finish what it was doing. Correct?**

Yes. The "One feature at a time" rule in the example CLAUDE.md of anthropics/cwc-long-running-agents says that a new task given by the user mid-session is added to `PROGRESS.md`, the project's handoff note between sessions, and the current item is finished first. The same rule tells Claude to work on exactly one item from `PROGRESS.md` per session and to finish it before starting another. Finished has a specific meaning there: tests passing and the screenshot verified.